**A vendor shipped a new tool on their MCP server. Surely that can't hurt chats already in progress on the Claude API?**

It can. A remote MCP server is free to change its tools at any time, and with the MCP connector (beta) an unpinned tool list can change along with it. If that happens in the middle of a conversation, the next Messages API request can fail the prefix check on thinking blocks and come back as a 400 error. The protection is pinning the tool list, a beta capability available with the `mcp-client-2026-09-15` or `mcp-client-2026-11-21` header. The API records the list each server returns, and a pinned list keeps what Claude receives the same while the conversation runs, whatever the vendor deploys. Send one such header, one that your platform accepts.